**Q: I assumed Claude could only hand me a flat table of numbers to paste into Excel. Our finance team needs tabs, formulas and charts. Is that out of reach?**

No. Claude's Excel Skill (`skill_id` `xlsx`) can generate multi-sheet workbooks that automatically include formulas, formatting and charts, according to the Claude Cookbook notebook "Claude Skills for financial applications" (October 15, 2025). It describes financial dashboards with Profit & Loss statements, balance sheet analysis, cash flow tracking and KPI visualizations, work that would typically take hours by hand.

The notebook calls the Skill from Python through a beta Messages request to `claude-sonnet-5-5` with the code execution tool. Keep each workbook modest: its authors found that 2-3 sheets work reliably, and they advise several focused files for complex dashboards.